**Omitting the `resource` parameter in Claude Desktop on third-party inference**

Omitting the OAuth `resource` parameter is an option open to administrators in organizations that run Claude Desktop on third-party inference. Claude ordinarily sends the MCP server URL as `resource` when it authorizes a connector, and Microsoft Entra ID rejects that value with `AADSTS9010010` unless the URL is registered as an Application ID URI. In this kind of deployment, an administrator can leave the parameter out instead of registering the URL in Entra.